**Q: Our company already has a commitment with Anthropic. A colleague says partner software from the Claude Marketplace can count toward it. Is she right?**

She is right. The "Buy agents and products" part of the Claude Marketplace sells Claude-powered software from Anthropic's partners, and the marketplace states that these tools can count toward a customer's existing Anthropic commitment. It names legal, finance and engineering tools powered by Claude as the kinds on offer. This part of the marketplace is separate from the other two, which cover plugins that connect apps, data and tools to Claude, and service partners who help with implementing and scaling Claude.